**Q: When I review diabetes charts I want to see every Type 2 code laid out together, parents and children, so I can tell whether something more specific exists. Does Claude's ICD-10 connector do that?**

That is the job of `get_hierarchy`, one of the tools in Claude's ICD-10 connector. Given a category prefix, it retrieves the full code family tree beneath it and shows parent-child relationships along with complication progressions. For your charts the prefix is "E11", which returns all 117 Type 2 diabetes codes. You could phrase the request as "Find all ICD-10 codes for Type 2 diabetes with complications. Show me the complete hierarchy." Keep in mind that category headers in that family, such as "E11" and "E11.3", are groupings and are not valid for billing.